**For Zoom Smart Embed events, my plan is to store the event ID so nothing gets processed twice, and to ignore types I don't recognize. Does that match the recommended approach?**

Yes, both parts match the operational notes in the Smart Embed postMessage Bridge Pattern, an example in the partner-built Zoom plugin (anthropics/knowledge-work-plugins). It advises persisting `event.id` for idempotency, meaning that handling the same event again has no further effect. That advice carries a condition, "if present", so your code shouldn't assume every event has an ID. The example also says to keep the event dispatcher tolerant of new event types. Its own listener for Zoom Phone Smart Embed does this with a `switch` on the payload's `type`, where the `default` case simply breaks.